**Q: For the runtime endpoint I typed `bedrock-runtime:CallWithBearerToken` into my Deny statement, mirroring the `bedrock-mantle:` one. Correct?**

The prefix is off. On Amazon Bedrock's `bedrock-runtime` endpoint, home of the `InvokeModel` and `Converse` APIs, both the IAM action and the condition key begin with plain `bedrock:`. To block long-term bearer tokens (Amazon Bedrock API keys) there, the statement denies `bedrock:CallWithBearerToken`, sets `Resource` to `*`, and applies `StringEquals` so that `bedrock:bearerTokenType` must equal `LONG_TERM`.

Leave your other statement in place. Tokens work on both endpoints, and `bedrock-mantle`, where Claude's Messages API runs, uses `bedrock-mantle:CallWithBearerToken` and `bedrock-mantle:bearerTokenType`. Together the two statements stop long-term tokens from being used, though they don't stop anyone from generating them.